The passphrase for MCP Inspector v2's encrypted `secrets.json` is required to decrypt what the file already holds. If it changes or is lost, decryption is no longer possible, so the Inspector reads the file as empty and refuses to overwrite it. There are two ways out: restore the original passphrase, or delete the file and enter the values again.